**Reading the usage of a cold start with Claude prompt caching**

Nothing is cached yet when an agent sends its first Claude Messages API request with breakpoints on tools, instructions, knowledge base documents and the final user message. All four segments are written to the cache, none are read, and almost no tokens fall after the last `cache_control` marker. The response's usage reflects this: the sum of the four segments appears as `cache_creation_input_tokens`, the reads as a `cache_read_input_tokens` of 0, and the tokens past the final breakpoint as an `input_tokens` value near 0.